**Unvalidated form updates in an Agent Skill**

An unvalidated update is one that Claude applies with no script checking the plan beforehand. Take an Agent Skill that has Claude update 50 form fields in a PDF from a spreadsheet. With the validation step absent, Claude might:

- reference fields that do not exist
- create conflicting values
- miss required fields
- apply updates incorrectly

The remedy is an intermediate `changes.json` plan file that is validated before the changes are applied.